**Questions a developer asks after inheriting a Claude Haiku 4.5 service**

*Is this model still offered?*
Yes. Its status reads Active (legacy): Claude Haiku 4.5 came out on October 15, 2025 and can still be called. The Haiku line has moved on, though. Claude Haiku 5.5 is the current Haiku model, and anyone running 4.5 should consider migrating to it.

*The code says `claude-haiku-4-5` in one file and `claude-haiku-4-5-20251001` in another. Are those two models?*
On the Claude API they lead to the same place. The dated string is the model ID, a pinned snapshot, and the short string is a convenience alias that resolves to it.

*A deployment script contains `claude-haiku-4-5@20251001`. Is the `@` a typo?*
No, that spelling is the ID on Claude Models on Google Cloud (Google managed). The Anthropic-managed variant of Claude Models on Google Cloud writes it with a hyphen, `claude-haiku-4-5-20251001`. Microsoft Foundry takes the undated `claude-haiku-4-5`.

*How recent is its knowledge?*
Two dates describe it. February 2025 is the reliable knowledge cutoff, meaning the point up to which Claude Haiku 4.5 knows the most and knows it most dependably. July 2025 is the training data cutoff. When judging whether the model knows a topic well, the February date is the relevant one.

*The service hard-codes the model's limits. Is there a way to look them up from code?*
The Models API serves that purpose. A program can query it for the limits and capabilities of Claude Haiku 4.5 instead of relying on numbers someone typed in.